The design sketch for a fantasy-football advisor says Claude will look up last night's scores online, open the articles it finds, and run a quick calculation on player stats. The developer intends to host it on Claude in Amazon Bedrock.

On the `bedrock-mantle` endpoint, that sketch cannot lean on server-side tools. Web search, web fetch, code execution, and advisor are all unavailable there. Agent infrastructure is missing as well: Agent Skills, the MCP connector, and programmatic tool calling cannot be used on this endpoint.

Tool use itself is supported on `bedrock-mantle`, including the Bash, Browser use, Computer use, Memory, and Text editor tools, so the design can build on those. These limits apply to `bedrock-mantle` and do not cover Claude Managed Agents, which has its own endpoint on Amazon Bedrock.